**Which work decisions suit the exercise**

Buying an instrument, selecting a method and choosing a journal for submission are all suitable choices to bring to Claude, on two conditions. There should be between two and four options, and your own rules about what to share with an AI must permit discussing the matter. A real choice of this kind is the starting point of the decision-model exercise in Claude Academy's AI Fluency for Scientists (beta), where Claude tabulates criteria, weights and scores.